**I'm writing a script against the Claude Plugins API and I only care about the newest version of our plugin. Do I have to look up its version ID first? And which ID goes where in the URL?**

No lookup is needed. The Get Plugin Version endpoint, `GET /v1/organizations/plugins/{plugin_id}/versions/{version}`, has two path parameters. `plugin_id` is the ID of the Plugin and carries the prefix `plugin_`. `version` is either the ID of a Plugin Version, which carries the prefix `pluginver_`, or the literal word `latest`, which selects the newest version:

```
GET /v1/organizations/plugins/plugin_01JyHfbRkZvD1gW7oTqXc3Ne/versions/latest
```

To read one particular version, replace `latest` with an ID such as `pluginver_01KaZmQpRsTuVwXyZ2b4c6d8`. The Plugins API serves only Claude Enterprise organizations without HIPAA readiness enabled.